Guessing a region is the wrong fix for Bedrock code being moved to the `anthropic` Python SDK 1.x. The value `"us-east-1"` was the implicit 0.x fallback, and writing it into code is correct only after confirming that the project was really using that default. Where a Dockerfile, env file, deployment manifest or AWS profile already provides a region, no edit is required. Where none does, set `AWS_REGION` or pass `aws_region=`. The calls to inspect are the `AnthropicBedrock()` constructions that have no `aws_region=` argument.